**Glossary: terms in Claude Platform's Usage and Cost Analytics API (beta)**

The terms below apply to `GET /v1/organizations/analytics/usage` and `GET /v1/organizations/analytics/cost`.

**`amount`.** On `/cost`, the cost after discounts and before credits, written as a decimal string in cents.

**`cost_type`, `token_type`.** Two extra ways of splitting `/cost` results. They don't use up any of the five `group_by[]` dimensions, and the rows they add are excluded from the `limit` count.

**Cursor.** The `next_page` value that identifies the following page of results. A data refresh can expire it.

**`data_refreshed_at`.** The point at which complete data ends, included in each response. Data normally lands within 4 hours, with 24 hours as the upper end. The value is `null`, alongside an empty `data`, when nothing has landed for any part of the requested range; spend may still have occurred.

**`description`.** A grouping on the legacy Admin API cost report. `/cost` has dropped it.

**HTTP 410.** The status for an expired cursor, seen from curl and from SDK iterators alike. Recover by starting over at the first page.

**`list_amount`.** On `/cost`, the list price, in the same format as `amount`: a decimal string in cents.

**Row.** The unit of a response. With no `time_bucket_width`, a row stands for one combination of `group_by[]` values over the entire range, and rows are ranked by `order_by`, largest first.

**`time_bucket_width`.** An optional parameter with no default value. Leaving it out produces whole-range rows and no time series.